Hannah is a platform architect whose agent, built with the Claude Agent SDK, has outgrown doing one job at a time. She wants to split a large codebase audit across many helpers working simultaneously, and her whiteboard is covered in home-made coordination schemes. Before committing to one, she would like to see how people who build such systems handle it.

The helpers she has in mind are subagents, which in the Agent SDK are specialized agents spawned for focused subtasks. The Claude Code team uses dynamic workflows to orchestrate many subagents at once, and a blog post on agent harness design describes how. Hannah can read it at https://claude.com/blog/a-harness-for-every-task-dynamic-workflows-in-claude-code. For the subagent capability itself, the Subagents page in the Claude Code docs is the place to learn more.